**Claude projects: the coordinator and its threads**

On November 30, 2026, Anthropic announced that its redesigned Claude projects experience is in beta on Team and Enterprise plans. The central idea is that one project gives the user one conversation for work that would otherwise be spread across several chats, whether that work is research, documents or code.

Two terms describe how such a project is built. The *coordinator* is the main chat that every new project has. A member describes the work there, and Claude helps manage it and guide it to completion by creating *threads*, which are the separate lines of work that a project runs. The member doesn't have to plan the division in advance. Asks and fixes can be sent as they come up, and Claude sorts each one into its own thread and runs the threads in parallel.

A member can take part at either level. Progress can be followed in the coordinator, and any thread can be opened to direct its details. What is finished and what needs the member's attention are visible in one place.

Threads don't begin from nothing. Each new one gets a head start from the project's instructions. Cloud threads additionally draw on the project's memory, which means they already know what has been decided, and they go on working after the user closes their laptop. The result, as Anthropic describes it, is that new work builds on what the project already knows and earlier decisions carry forward.